Deshawn coordinates a neighborhood youth sports league with six staff members. He assumes that AI products are mostly adopted by large international charities, and he doubts that a group as small as his fits the pattern.

Anthropic's own figures point the other way. When it released the Claude for Nonprofits plugin on October 26, 2026, Anthropic said that more than 25,000 nonprofits used Claude in their work. It described most of them as small, local operations, and said that more than 75% of them had fewer than 10 Claude seats. A six-person league with a seat for each staff member would sit inside that majority. Anthropic also said it thought the plugin release would have its biggest impact on these small, local organizations. That was Anthropic's expectation at release, and it was stated as such.